**Worked example: reading one item from the legacy Claude API cost report**

The object below is one entry in a daily bucket's `results` list from `GET /v1/organizations/cost_report`, a legacy endpoint of the Claude API.

```json
{
  "amount": "123.78912",
  "context_window": "0-200k",
  "cost_type": "tokens",
  "currency": "USD",
  "description": "Claude Opus 5.5 Usage - Input Tokens",
  "inference_geo": "global",
  "model": "claude-opus-5-5",
  "service_tier": "standard",
  "speed": "standard",
  "token_type": "cache_creation.ephemeral_1h_input_tokens",
  "workspace_id": "wrkspc_01AbCdEfGhJkLmNpQrStUvWx"
}
```

**How much was spent?** `amount` is a decimal string counted in the lowest units of the currency, and `currency` is currently always `"USD"`, so the figure is in cents. Dividing 123.78912 by 100 gives $1.2378912, or about $1.24. Reading the string as dollars would give $123.79, which is one hundred times too much. By the same rule, `"123.45"` represents $1.23.

**Which tokens were billed?** `token_type` is `"cache_creation.ephemeral_1h_input_tokens"`. The other four possible values are `"cache_creation.ephemeral_5m_input_tokens"`, `"cache_read_input_tokens"`, `"output_tokens"` and `"uncached_input_tokens"`. The field is filled only for token costs in a report grouped by `description`. Had `cost_type` been `"web_search"`, `token_type` would be `null`.

**What does `"global"` mean?** `inference_geo` takes its value from one of two places. If the requests behind this cost set an `inference_geo` parameter, the field matches it. If they did not, the field shows the workspace's `default_inference_geo`. The item alone doesn't say which of the two applied. The other values are `"us"` and `"not_available"`, the latter for models that do not support specifying `inference_geo`. The field is always `null` when the report is not grouped by inference geo.